**Q: Funny thing happened. I had the agent start my tau2-bench sweep with nohup in the background, and a "background task completed" message showed up right away. So the sweep finished?**

Don't read it that way. The eval-audit-and-sweep skill in Anthropic's "Picking the Right Model" workshop warns against launching the sweep runner like this from a shell-out tool:

```bash
nohup python sweep_runner.py > out &
```

The trailing `&` makes the shell fork and return exit 0 immediately. That produces a "background task completed" notification the instant the sweep starts, and the notification can look identical to a real completion. It tells you only that the shell returned.